**A stopped primary thread sat in `running` for hours, then failed with `retries_exhausted`. Why? Claude Managed Agents beta, async tools.**

Paused scripts can cause this. After a stop other than the budget, the server can pause scripts because the agent has a lot of unread output. Unless a call waits on you, the primary thread stays `running` until you send a message or an interrupt. After a few hours with neither, the server sends `session.error`, and the thread goes idle with `retries_exhausted`.

The server ends the paused scripts instead on a subagent's thread. It also ends them on the primary thread after the stop at which a message ends scripts: an `exhausted` error (`retry_status` type `exhausted`) from outside a model request.